Before launch, the tester on a crossword-hint app wants to run the same puzzle batch once in each geography where the workspace permits inference. Her plan is to duplicate the assistant's definition for every location.

Claude Managed Agents needs no duplicates for this. A session (one stateful run of an agent) can be created with the `agent_with_overrides` form, and an `inference_geo` inside the override's `model` object is applied to that session alone. In the Python SDK:

```python
session = client.beta.sessions.create(
    agent={
        "type": "agent_with_overrides",
        "id": agent.id,
        "model": {"id": model_id, "inference_geo": geo},
    },
    environment_id=environment_id,
)
```

The API validates the geo against the workspace's `allowed_inference_geos` when the session is created, so she should take `geo` from that allowed set. Because the override replaces the agent's `model` object in full, the agent's `effort` is not carried over either; set it in the same object if it matters.